**Safety classifiers on Claude Fable 5.1**

Safety classifiers run on Claude Fable 5.1 requests, and when a request is declined the Claude API response reports it through the `stop_reason` field:

```text
stop_reason: "refusal"
```

The classifiers can be wrong. A benign coding request can come back with this value, a case known as a safeguard false positive. An application built on Claude Fable 5.1 should therefore expect the value even when all of its traffic is ordinary software work, and should not read it as proof that the request was harmful.